**Can our bootstrap server deliver the pinned proxy setting to Claude Desktop on 3P? I'd expected any setting could come that way.**

Not these two. Claude Desktop on 3P ignores `egressProxyUrl` (a fixed proxy address) and `egressProxyPacUrl` (a PAC script address) when they appear in a bootstrap server's response. It reads them from three places only:

- an MDM profile
- registry policy
- a local configuration file

Move the key to one of those, then quit and reopen the app, which reads both keys once at launch. If you choose a local file, note that the app ignores both keys there when an MDM profile or registry policy sets either one. Pinning needs Claude Desktop 1.44121.1 or later.